**Restrictions on tag grouping**

Tag grouping on `GET /v1/organizations/analytics/usage` (Claude API, beta) means putting `tags.claude_project[<key>]` or `tags.claude_apps[<key>]` in `group_by[]`. It carries the same date-range limits as the `claude_project_id` row field. It cannot be combined with `group_by[]=rbac_group_id` or with the `rbac_group_ids[]` filter. A request that groups by a tag gets a 400 when it uses a parent organization's API key, or when the organization can't use these tags. This combination is not allowed:

```
group_by[]=tags.claude_project[cost_code]&group_by[]=rbac_group_id
```